The Pega Blueprint connector links Claude to Pega Blueprint, an AI-powered application design tool. It exposes Blueprint's generation engine to Claude via MCP (the Model Context Protocol). With the connector in place, a user can turn a plain-language idea into a complete, build-ready application design, and the user does not have to leave the conversation with Claude to get it.